Four hundred hiking trails, each needing a two-line description: that was the backlog facing the developer of an outdoor-routes app. Her Ruby script looped over the trails and called Claude once per row, though nobody needed the text immediately.

Work like this can go to Claude Platform as a Message Batch, a single submission holding many requests. In the Claude Ruby SDK she calls `client.messages.batches.create` with a `requests:` array. Every element is a hash with two keys: `custom_id`, her own label for the request, and `params`, the ordinary message parameters.

```ruby
batch = client.messages.batches.create(
  requests: trails.map do |trail|
    {
      custom_id: "trail-#{trail[:id]}",
      params: {
        model: :"claude-opus-5-6",
        max_tokens: 16000,
        messages: [{ role: "user", content: "Describe this trail: #{trail[:notes]}" }]
      }
    }
  end
)
```

She saves `batch.id`, since processing can take up to 24 hours.